The scheduled invoice chaser at a plumbing-supplies wholesaler needs stored secrets. Its developer plans to sync the Claude Managed Agents deployment and its vault, the container for credentials, in one pass and link them by file path.

This one link cannot be a path. `ant apply` (the `ant` CLI's sync command, version 2.18.0 or later) resolves relative paths for fields such as `agent` and `environment_id`, but `vault_ids` on a deployment takes only `vlt_...` IDs. The work therefore happens in order: apply the vault, read its ID from `claude-lock.json`, where `ant apply` records resource IDs, and copy it into `vault_ids` in the deployment file.

```sh
ant apply vaults/billing.yaml
jq -r '.resources["./vaults/billing.yaml"].id' claude-lock.json
# copy the vlt_... value into vault_ids, then:
ant apply deployments/invoice-chaser.md
```

Each key under `resources` is the file's path as the plan prints it.